The front matter of the `meeting-sdk/linux` skill in the partner-built Zoom plugin for Claude (anthropics/knowledge-work-plugins) sets `user-invocable` to `false` and lists eight trigger phrases about headless Zoom bots on Linux, raw recording, transcription, Docker, PulseAudio and raw data access:

```yaml
name: meeting-sdk/linux
user-invocable: false
triggers:
  - "linux meeting bot"
  - "headless zoom bot"
  - "meeting sdk linux"
  - "zoom raw recording linux"
  - "meeting transcription bot"
  - "zoom docker bot"
  - "pulseaudio zoom"
  - "meeting sdk raw data"
```